**I'm new to this. If I want Claude to work as an autonomous agent, do I have to build the sandbox and the surrounding machinery myself?**

You don't have to. Claude Managed Agents, launched in beta on April 8, 2026, is a fully managed agent harness, meaning the surrounding system that runs Claude as an autonomous agent. It comes with secure sandboxing, built-in tools, and streaming through server-sent events.

Your part happens through the API: you create agents, configure containers, and run sessions. At launch, every Claude Managed Agents endpoint required the beta header `managed-agents-2026-04-01`, so the header belonged on all of those calls, whether they created an agent or ran a session.